Turning off the live app interfaces that some connectors show in Claude depends on the kind of account. An individual user opens the "Search and tools" menu in the conversation and disables specific connector tools there. On a Team or Enterprise plan, the request goes to the organization owner. The owner can keep the connector and its text-based tools working normally while switching off only the tool calls that render interactive connectors, a control found in Organization settings > Connectors.